**I passed `offset=0` to `get_session_messages()` expecting the newest messages, like a feed. I got the opening of the chat instead. Bug?**

That is the expected behavior. In the Python Claude Agent SDK (v0.1.51 or later), `get_session_messages()` applies offsets in chronological order, oldest first, so page 0 is the start of the conversation.

```python
from claude_agent_sdk import get_session_messages

# The opening 50 messages; DEMO_DIR is the project directory
first_window = get_session_messages(session_id, directory=DEMO_DIR, limit=50, offset=0)
```

The `limit` and `offset` arguments let you load a long session one window at a time. A chat view might show the last 50 messages on open and fetch older pages as the user scrolls up. Since counting starts from the oldest message, those recent messages sit at the highest offsets, and older pages use smaller ones.